**Q: Under what circumstances would you turn on fine-grained tool calling in the Claude API?**

Fine-grained tool calling streams tool-argument chunks as soon as Claude generates them, by disabling the API's JSON validation and the buffering that comes with it. Consider it when:

- You need to show users real-time progress while tool arguments are generated.
- You want to begin processing partial tool results as quickly as possible.
- The default buffering delays are hurting your user experience.
- You are comfortable implementing robust JSON error handling.

The last point matters because invalid JSON can reach your code once validation is off. To enable the feature, set `eager_input_streaming` to `True` on the tool.